**Q: New to Slack events here. When someone @-mentions the Cookbook data bot, how does it pull out the actual question, the attachment, and the place to reply?**

The `app_mention` handler in the Claude Cookbook Slack data analyst bot (Bolt for Python with Claude Managed Agents) reads them from the `event` object:

```python
thread_ts = event.get("thread_ts") or event["ts"]
question = event["text"].split(">", 1)[-1].strip()
slack_file = (event.get("files") or [None])[0]
```

The first line picks the thread, using the event's `thread_ts` when present and falling back to its `ts`. The second cleans the text: a mention arrives as `<@BOTID> question`, so splitting once on `>` drops that prefix. The third takes the first attached file, or `None` when nothing was attached. Only that first file is passed along for analysis.